**Trying the webhook handler on my Mac first: what must be in place?**

*Before I launch a self-hosted Claude Managed Agents webhook handler (Python SDK, beta), what does the machine need?*

The handler host needs these things ready before startup:

- The environment ID and environment key, which the Python sample reads from `ANTHROPIC_ENVIRONMENT_ID` and `ANTHROPIC_ENVIRONMENT_KEY`.
- The webhook signing key, used to verify incoming payloads.
- A working directory that already exists and that the handler's user can write to. The samples use `/workspace`.

```bash
export ANTHROPIC_WEBHOOK_SIGNING_KEY="whsec_..."
```

On macOS, `mkdir` can't create `/workspace`, because the root volume is read-only. Create `~/workspace` and give the worker the full path that `echo ~/workspace` prints, since the SDK doesn't expand `~`. The webhook endpoint itself must be one that Anthropic can reach.